A tabletop role-playing companion narrates long campaigns with Claude. It asks a parsing helper to stream its output, has the SDK shrink the growing conversation, sends one low-level request as raw bytes, and branches on whether a result is a stream object. All four habits break on the `anthropic` Python SDK 1.x.

Each has a specific fix:

- A `parse(stream=)` call becomes `messages.stream()`.
- The `compaction_control` argument is replaced by server-side compaction.
- Raw bytes passed as `body=` move to `content=`.
- `isinstance` checks against `Stream` must be retargeted.

The raw-bytes edit is a keyword swap, where `payload` is a `bytes` value:

```python
# 0.x
body=payload
# 1.x
content=payload
```

To confirm nothing was missed, the developer searches again for these patterns, runs `python -m compileall -q` on the upgraded directory, and runs the project's type checker, which catches nearly every remaining call site on 1.x.